Moving a shell-running application from one current Claude model to another raises a compatibility question: will the tool definition still be accepted, and does a beta header have to be added? On the Claude API, the definition carries over and no beta header is involved, provided it uses the current bash tool version. Every model from Claude Sonnet 3.7 (since retired) onward takes that version, current models included. The bash tool is a client tool, meaning Claude names a command and your application runs it. The version to put in the `type` field is `bash_20250124`.